An application sends three requests with prompts of 40,000, 95,000 and 120,000 tokens, and much of the third is served as a prompt cache hit. Only the third is over 100,000 tokens, so only the third pays the higher prices, and the cached portion does not change that outcome. The first two are not repriced afterward. This per-request treatment belongs to Claude Haiku 5.5 on Claude Platform, where prices depend on prompt length and each request is priced on its own.